**Is Claude's Project tags feature generally available yet?**

Yes. Anthropic announced in the Claude changelog that Project tags became generally available, and the announcement limits it to eligible Claude Enterprise organizations. The changelog entry lists the product as Claude and the account type as Enterprise. Project tags lets people in those organizations attach a code the organization already uses to projects, chats, and sessions, and then see most of their spend by tag. General availability here applies to Enterprise organizations that are eligible, so the word "eligible" is part of the announcement's terms.